**Keeping some members on local Cowork**

Suppose a Claude Enterprise organization on the unified HIPAA configuration wants one team to keep starting Cowork tasks on their own computers in Claude Desktop, while others use the combined chat and Cowork experience. The way to do this is a custom role without unified Claude, given to that team. The role is needed because any member who has unified Claude sees new tasks go to the cloud and loses the ability to begin a new Cowork (local mode) task.